**Q: My Claude apps gateway policy for `eng-contractors` isn't matching, and the group is called `Eng-Contractors` in our identity provider. Does capitalization count? What else can I match on?**

Capitalization counts for groups, so use the identity provider's exact casing. A policy's `match` block takes these forms:

* `match: {}` selects every authenticated user.
* `match: { groups: [a, b] }` selects users whose JWT `groups` claim contains any listed group. The comparison is case-sensitive.
* `match: { email_domain: example.com }` compares the part after the last `@` in the JWT's `email` claim. It is case-insensitive and accepts one domain per policy.
* `match: { groups: [a], email_domain: example.com }` requires both conditions to match.

Changing your policy to `groups: [Eng-Contractors]` resolves the casing mismatch.